**Decision guide: watching, scaling and measuring work in Claude Code 2.1.269**

Claude Code is Anthropic's agentic coding tool. This guide matches common needs to features that version 2.1.269 added or promoted.

**If the display shows more than you want to read,** run `/focus`. It reduces the view to your prompt, a one-line work summary and the response. Version 2.1.269 added a spinner tip that recommends the command.

**If you use VS Code and want to follow sub-agents,** meaning the agents working under your session, there are two places to look. Focus view shows live progress rows for running subagents under the tool-call groups. For more detail, use the "N agents" pill in the footer, which opens the agent map. The map has a card for each agent and transcripts that you can read but not edit.

**If one sub-agent should end early,** open the agent map and use its Stop agent action.

**If a workflow's fan-out is inference-bound,** raise the Workflow tool's per-run limit on concurrent agents with the environment variable `CLAUDE_CODE_WORKFLOW_MAX_CONCURRENT_AGENTS`. Allowed values run from 1 to 256.

**If model discovery through an LLM gateway needs longer,** the relevant limit is a different one. The `/v1/models` discovery timeout defaults to 3 seconds, and `CLAUDE_CODE_GATEWAY_MODEL_DISCOVERY_TIMEOUT_MS` extends it.

**If you need a repeatable score for a plugin,** use `claude plugin eval`. It runs the plugin's eval suite against Claude Code and delivers scored, reproducible results as JSON along with an HTML report. Run `claude plugin eval --help` for its options.